**Retriever.add_document**

`add_document` on the Python `Retriever` class passes one document to every search index that the `Retriever` wraps. The class comes from the multi-index RAG (retrieval-augmented generation) pipeline in Claude Academy's Building with the Claude API course. The method takes a `Dict[str, Any]`, loops over the stored list `self._indexes` and calls each index's own `add_document` method with that document.

```python
def add_document(self, document: Dict[str, Any]):
    for index in self._indexes:
        index.add_document(document)
```